When every member of a team should run Claude Code in the same sandboxed environment, the setup belongs in the team's repository. The approach to begin with needs Docker, involves a medium amount of setup, and isolates the full development environment. Copy the preconfigured dev container into the repository to standardize the sandbox across the team.